**`SignatureDoesNotMatch` caused by a second proxy**

`SignatureDoesNotMatch` on a Claude Tag **AWS SigV4** custom connector can come from a proxy or gateway of your own placed between Anthropic and AWS. Agent Proxy, Claude Tag's signer, has already attached a signature to the request. A second proxy that adds, strips, or reorders headers, or that re-signs the request, invalidates it. To fix this, point the connector's **Allowed websites** field at the AWS endpoint directly.